**One request builder for live calls and batches**

*I want Claude Opus 4.8 to pick up whatever Claude Fable 5.2 declines. Our TypeScript code shares a single params object between interactive Claude API calls and Batches API jobs. What do I add?*

For interactive calls, use the beta server-side `fallbacks` parameter, which re-runs a declined request on the listed model within the same call:

```typescript
const response = await client.beta.messages.create({
  model: "claude-fable-5-2",
  max_tokens: 16000,
  betas: ["server-side-fallback-2026-07-01"],
  fallbacks: [{ model: "claude-opus-4-8" }],
  messages: [{ role: "user", content: "Review this deployment script." }],
});
```

Don't put it in the shared object, because the Batches API rejects `fallbacks`. Add it only on the live path. The parameter is also unavailable on Amazon Bedrock, Vertex AI and Microsoft Foundry, and isn't listed for Claude Platform on AWS.